# Troubleshooting: List Tunnel Certificates (Admin API, beta, deprecated)

These entries cover `GET /v1/organizations/tunnels/{tunnel_id}/certificates`, the Anthropic Admin API call that lists the certificates registered on an MCP tunnel.

**A certificate you expected is missing.** Check whether it has been archived. The endpoint omits archived certificates unless you ask for them, because the optional boolean `include_archived` is `false` by default. Add it to the query string:

```bash
curl "https://api.anthropic.com/v1/organizations/tunnels/$TUNNEL_ID/certificates?include_archived=true" \
    -H 'anthropic-beta: mcp-tunnels-2026-05-19' \
    -H "Authorization: Bearer $ANTHROPIC_API_KEY"
```

**The list is shorter than you intended.** Look at `limit`, the optional query parameter that caps how many certificates come back. Leaving it out means a cap of 20. The lowest allowed value is 1 and the highest is 1000.

**The response has HTTP status 403.** Read `error.details.error_code` in the response body. This endpoint can return the code `sandbox_egress_restricted` with status 403. That code is not the only possible failure, since the general HTTP errors that any method can return also apply, so inspect the body before assuming which error occurred.

**You are unsure which header and scope an existing integration needs.** The pair for this endpoint is `mcp-tunnels-2026-05-19` in the `anthropic-beta` header and the `org:manage_tunnels` scope. With those, existing integrations continue to function during the migration window.

**You want to know how long the call will keep working.** It lasts only through the migration window. After that the endpoint will be removed, and its successor is `/v1/tunnels` on the Claude API.